Creating items in an Astravue workspace from Claude is handled by tools named for each item type. Tasks have `astravue_create_task`, `astravue_create_subtask` and `astravue_create_personal_task`. Projects and spaces have `astravue_create_project` and `astravue_create_space`. Tags, statuses, checklist items and filters have `astravue_create_tag`, `astravue_create_task_status`, `astravue_create_checklist_item` and `astravue_create_filter`. Custom fields have `astravue_create_custom_field` and `astravue_create_custom_field_option`. The shared `astravue_` prefix marks them as tools of the Astravue App.